An IT administrator at a logistics firm has watched new Claude features appear through the autumn and wants one hour in which someone explains what they mean for her staff. She would rather hear it from the people who build the product than piece it together herself.

Anthropic's webinar "Claude Rearview Roadmap Review: November 2026" was scheduled to cover this ground. Its slot was November 19, 2026, from 1:00 to 2:00 PM PT. Anthropic billed it as a live look back, led by the Anthropic product team, at what had shipped. The billing promised to address what each change means for an organization's admins and for its users, so it spoke both to her own role and to the colleagues she supports. The featured speaker was listed as Steph Soderborg, who works in Product Strategy & Operations at Anthropic.